Everything written since the database backup started is lost when you roll back self-hosted Claude Managed Agents by restoring that backup. This is the price when the pre-upgrade release refuses to run on the migrated database, since an upgrade's migration has no undo. If the pre-upgrade release can run on that database, no records are lost, and the method in that case is a redeploy of the old release.